**Q: I'd like my hookify rules to be consistent. Is there a convention for what to call them and their files?**

There is. In the hookify plugin from anthropics/claude-plugins-official, each rule is its own file, named on this template:

```
.claude/hookify.{rule-name}.local.md
```

The `/hookify` command gives three guidelines for the rule name. It uses kebab-case (lowercase words joined by hyphens), it is descriptive, and it starts with an action verb: block, warn, prevent or require. The command's examples are `block-dangerous-rm`, `warn-console-log` and `require-tests-before-stop`. Putting the second of those into the template gives the file `.claude/hookify.warn-console-log.local.md`.